A subtitle-editing service is writing a glossary for its internal wiki. Under "administrator," someone has copied the service's own definition, anyone who can invite teammates, and applied it to Claude account linking too.

The entry needs a separate definition. In Claude Platform OAuth, an administrator is a member of a Claude organization (an organization account with Anthropic) who has the Admin role or the Billing role. Either role qualifies, and a title inside the subtitle service is not part of the definition.

The wiki should also mark the meaning as specific to Claude Platform OAuth, along with its neighbors. A user profile is a record in your organization standing for a customer, a connection is the record of a link to your app, and an identity provider is your own JWT-signing service.

Claude Platform OAuth is a Beta Service that can change and might not suit production use.